**Rewrite versus targeted edit: Claude Fable 5.1 compared with Claude Fable 5**

A whole-file rewrite outputs a text file again from top to bottom, while a targeted edit changes only the relevant part. Claude Fable 5.1 chooses the rewrite more often than Claude Fable 5 does. The file that results is usually identical either way. The difference lies in cost: a rewrite uses more output tokens and takes longer, except when the file is short or when most of its content is changing.